Consider a codebase with a TypeScript service and a Python script, both meant to reach Claude Models on Google Cloud (Google managed), which Google runs within Agent Platform. The TypeScript side adds a package made for this purpose, while the Python side installs the Anthropic SDK with its `vertex` extra.

```bash
# TypeScript
npm install @anthropic-ai/vertex-sdk

# Python
pip install -U "anthropic[vertex]"
```

After either install, the SDK client that connects to the offering is `AnthropicVertex`.